A family-tree hobby site turns census transcriptions into short biographies with the Claude API. The code saves the text of each reply and throws everything else away, so nobody knows how many tokens a biography takes. Its maintainer assumes the cost review has to wait until data accumulates.

It can start now. Adding per-request logging of `response.usage` is itself a free-win change, the category of edits that come without any loss of output quality, and it goes on the change list as its own diff. Meanwhile the analysis proceeds on the estimate from the request-building code: system prompt and tool schema size, inlined reference material, response length, `max_tokens`, model and effort. Once the logs exist, a representative day of them turns cache hit rate, the input/output split and thinking-token spend into measurements.